**Q: Odd side effect: after adding a one-minute client timeout, the "long request" error from `@anthropic-ai/sdk` vanished. So the problem is solved?**

The guard is gone, but the risk isn't. The Anthropic TypeScript SDK normally refuses non-streaming Messages requests whose `max_tokens` exceeds 21,333. Any `timeout` value disables that check, whether it's on the client or on one request, and even a short one counts:

```typescript
const client = new Anthropic({ timeout: 60 * 1000 });
```

Your large non-streaming request now gets sent. Some networks might drop idle connections after a while, which can make it fail or time out with no response from Anthropic. For a non-streaming call, that one minute also covers the whole time that Claude takes to respond.

Treat `timeout` as the last resort here, for cases where you can neither stream nor lower `max_tokens`.